Scanners, an omni gateway, services, service facets, business groups and MCP (Model Context Protocol) server state each appear in the name of a tool on one Claude marketplace plugin page. Two of these tools start with `create`: `create_scanner` and `create_omni_gateway`. Two start with `fetch`: `fetch_services` and `fetch_service_facets`. The remaining pair start with `get`: `get_business_group` and `get_mcp_server_state`. All six are listed tools of the MuleSoft MCP server.